**Q: A Claude Desktop EDR install failed with kind `switched_off`. Did one of our admins turn something off?**

No, `switched_off` means Anthropic switched off the EDR (endpoint detection and response) integration for Claude's virtual machine. A fully third-party deployment has no such switch. The common reason is `vendor_blocked`, and with that reason `edr_vendor_id` has a different meaning than usual: it holds the vendor you named in `workspaceVmEdrVendorId`, instead of the vendor the VM says signed the package. Before Claude Desktop 19.28495.0, that setting is called `coworkEDRIntegrationVendor`. If `edr_outcome_reason` is absent from the failed event, Anthropic switched the integration off for every vendor.